**Decision guide: is `/eval-builder` the right tool?**

Claude Code's `/eval-builder` command replays `/code-review` on old pull requests from your Git history, reports which past bugs the review misses, and helps you write `REVIEW.md` rules to catch more of them. Match your need against the cases below.

| Your situation | Fit |
|---|---|
| You want to know how `/code-review` performs on your own code | Yes. You see which past bugs it catches and where it has gaps. |
| A bug got through review | Yes. Find out why `/code-review` missed it, then close the gap with a `REVIEW.md` rule. |
| You are editing the root `REVIEW.md` | Yes. Check that the change helps before merging it. |
| You have a custom classifier for Claude Approvals | Yes. The command can test that too. |
| You want scores for the Code Review service | No. The scores describe the `/code-review` command. |

The last row is easy to overlook. Code Review is the service that comments on pull requests on GitHub. It runs its own review, so its results can differ from what an eval reports.

**Check your access next.** `/eval-builder` is in public beta, and these account and version conditions can rule it out:

- It needs a Claude subscription. API keys aren't supported, so if `ANTHROPIC_API_KEY` is set in your shell or settings, remove it before you start Claude Code.
- It needs Claude Code v2.1.346 or later.
- On a Claude subscription, organizations that have HIPAA enabled can't use it.